When reviewing Claude Managed Agents code, look at where `agents.create()` is called. The call provisions an agent, the persisted configuration that sessions reference by ID. If it sits inside a function that runs per request or per cron tick, the placement is wrong. Hoist it into one-time setup and persist the ID that results. The frequently called function should then load the stored ID and start a session, shown here in Python:

```python
session = client.beta.sessions.create(
    agent=AGENT_ID,
    environment_id=ENVIRONMENT_ID,
)
```